**Q: I saw Nevis in the Claude marketplace. What is it, and what does it have to do with Claude?**

Nevis describes itself in its Claude marketplace listing as "the AI platform for wealth management." Its link to Claude is an MCP connector, the integration that lets you work with Nevis from inside Claude. The listing has an "Add to Claude" button for adding it. The connector comes with a set of tools, such as nevis_get_client and nevis_list_tasks, that cover clients, notes, tasks, comments and users in Nevis. An active Nevis account is needed to use the connector.